**Will I pay for Claude Fable 5.1's thinking blocks, or hit an exception, when the next request goes to Claude Opus 5.5?**

Neither happens because of those blocks. Claude Opus 5.5 can't read thinking blocks produced by Claude Fable 5.1, and under preserved thinking a block that the new model can't use never triggers an error. The Claude API drops it for that one request and leaves it off the bill. What you give up is the reasoning itself: Claude Opus 5.5 writes its answer without it. Other parts of a switch can still return a 400, namely a thinking type that the new model doesn't accept, or a changed `system`, `tools`, or earlier message that fails the prefix check.